Writing the sign-in code is the second step in setting up signing in with Claude, the beta sign-in option for MCP connectors. The work happens on the developer's authorization server and has two parts: adding a Claude button and handling Claude's request, which is the authorization request that asks for access to the person's account. The developer then tries the flow on a test server.